When you already hold a Claude Enterprise group's ID and want its current name, or want to see whether it was created directly (`direct`) or provisioned by an identity provider (`scim`), fetch that one group and read `name` and `source_type`. An Enterprise Admin API key with `read:rbac_groups` covers the lookup. The Admin API request is `GET /v1/organizations/rbac_groups/{rbac_group_id}`, which Python code makes through the SDK's `retrieve` method:

```python
client = anthropic.Anthropic()

group = client.beta.organization.rbac_groups.retrieve("rbac_group_01UvWxYzAbCdEfGhIjKlMn")
print(group.id, group.name, group.source_type)
```